Three values are needed to name a workspace as an IAM resource on Claude Platform on AWS: the region the workspace is bound to, the account ID, and the tagged workspace ID (`wrkspc_...`) that requests pass in the `anthropic-workspace-id` header. The region is always filled in and matches the workspace's binding. Placed into the template below, these values form the ARN of the `workspace` resource type:

```text
arn:aws:aws-external-anthropic:{region}:{account-id}:workspace/{workspace-id}
```